**Q: How much will this eval add to my repository? I'm new to `/claude-api build-eval` and nervous about bloating things.**

You'll see real numbers before deciding. At its final step, the workflow counts files and bytes under `.claude/hillclimb/<flow>/` twice: once with `traces/` (the run transcripts) and once without. It also counts the runner and the input files, wherever in your project they live. Those measured totals appear in the commit question. The recommended "Commit the eval" option is quoted as "N files, ~X MB", and "Commit the eval and transcripts" as "M files, ~Y MB". The gap between the two figures is what the transcripts of your Claude app's runs would add, so you can weigh the choices on actual counts.